Where do log messages go when a Claude API client is created with no logging configuration? In the Anthropic TypeScript SDK, they go to the global console, `globalThis.console`. Redirecting them means handing the client a logger from another library, and most will do: bunyan, signale, consola, winston, @std/log and pino are all on the supported list. The client option that accepts it is called `logger`.

```typescript
import pino from "pino";

const client = new Anthropic({
  logger: pino({ level: "debug" }),
  logLevel: "debug"
});
```